A ski-resort avalanche-education chat keeps conversations in message threads and continues long lessons that got interrupted. The plan is to enable backup models only on turns that look risky.

That plan conflicts with how message threads treat `fallbacks`, the field for server-side fallback (beta, Claude API, header `server-side-fallback-2026-07-01`). The field goes on every request of a thread or on none. A turn written by a fallback model isn't stored in the thread, and the API might skip a fallback model.

Interrupted lessons follow the rules for Resumable Messages. A fallback model starts the interrupted text again from the beginning, so appending its output to the old fragment would repeat material. A request that resumes after `max_tokens` or after the server timeout gets no fallback at all, and a refusal there needs handling in the app.